**Q: If a column in my export is ambiguous, the instrument-data-to-allotrope skill is supposed to ask me about it instead of just picking a mapping, correct?**

Correct. The skill, in the bio-research plugin of Anthropic's anthropics/knowledge-work-plugins repository, gives Claude an explicit instruction for cases where it is unsure how a field maps to the Allotrope Simple Model (ASM). Its examples of such doubt are whether a value is raw data or calculated, and whether it is a device setting or an environmental condition. Claude is told to refer to `references/field_classification_guide.md` for guidance. When ambiguity remains after that, the instruction is to "confirm with the user rather than guessing."